So that the Claude Office add-in can load skill files from cloud storage, the bucket must permit GET requests from the origin `https://pivot.claude.ai`, a one-time setting. Azure states the rule on the command line, as blob service CORS rules. GCS and S3 read it from a `cors.json` file that lists the origin and method. In the order Azure, GCS, S3, these are the bucket CORS commands from Anthropic's claude-for-msft-365-install plugin:

```bash
az storage cors add --services b --methods GET --origins https://pivot.claude.ai --allowed-headers '*' --account-name <name>
gsutil cors set cors.json gs://<bucket>
aws s3api put-bucket-cors --bucket <name> --cors-configuration file://cors.json
```